**Q: I keep regenerating my OAuth token because Claude returns `organization_mcp_servers_disabled`. Is my `authorization_token` bad?**

That code isn't about your token, so new credentials won't clear it. The Messages API returns `organization_mcp_servers_disabled` when a request contains `mcp_servers` and your organization's **Allow access to the MCP connector** setting is off. The MCP connector is the beta feature behind `mcp_servers`; it connects Claude to remote Model Context Protocol servers directly.

An organization admin controls the setting on the Capabilities page of the Claude Console (platform.claude.com/settings/capabilities). It is on by default, so seeing this error means it was turned off. Ask an admin about re-enabling it, and allow up to an hour for the change to apply. The setting exists on the Claude API, Claude Platform on AWS, and Claude Models on Google Cloud (Anthropic managed).